Rashid reviews code for a payments team and has one worry about letting Claude commit to pull requests. He might approve a change at noon, new commits could land afterward, and the pull request could merge on his old approval.

GitHub branch rules address this, and they should be added before PR Steward, the feature that pushes those commits, is turned on. On the default branch, add a ruleset rule that requires a pull request with at least one approval. In the same rule, either dismiss stale approvals when new commits are pushed or require approval of the most recent push.

Rashid should know that the required approval isn't always a person's. Claude's review can count under a Claude Approvals policy that lets Claude approve, and so can an approval from a session in a self-hosted environment.